Tool definitions sent in a Claude API request take up room in the context window, the model's working memory for the conversation and its response. A developer who finds that the definitions themselves use too much of that room can defer them. The feature for deferring tool definitions is the tool search tool.